**Q: Are the timestamps on Claude Managed Agents objects strings in PHP? I was about to run `updatedAt` through a date parser.**

Skip the parser, since the value is already a date-time object. That holds in the PHP SDK (1.0.0 or later) for `updatedAt`, found on each version of an agent, and for `archivedAt`, found on an archived agent. To print either one, call `->format()` on it, for example with `DateTimeInterface::ATOM`:

```php
foreach ($client->beta->agents->versions->list($agent->id)->pagingEachItem() as $version) {
    echo $version->updatedAt->format(DateTimeInterface::ATOM) . "\n";
}

$archived = $client->beta->agents->archive($agent->id);
echo $archived->archivedAt->format(DateTimeInterface::ATOM) . "\n";
```

Both calls belong to the Managed Agents beta under `$client->beta->agents`.